**Which Kubernetes Secrets does a Helm MCP tunnel install leave for me to delete?**

For a departing Claude Enterprise MCP tunnel install, look for these:

- `mcp-tunnel`: certificate authority (CA) and server certificate, stored by setup
- `tunnel-connect`: connect token
- `tunnel-setup`: setup token
- `tunnel-ca`: your own CA
- `tunnel-tls`: your own server certificate

Names change when you replace a connect token or your own CA, so check what really exists. List the Secrets, then edit the delete command to name `mcp-tunnel` and each one that you created for a token, CA, or certificate:

```bash
kubectl -n mcp-tunnel get secrets
kubectl -n mcp-tunnel delete secret mcp-tunnel tunnel-connect
```

Use the departing install's own cluster context and install name.